# How to read the top of a triage-nda report

Running `/triage-nda` from the Legal plugin in Anthropic's knowledge-work-plugins repository is meant to produce an "NDA Triage Report", the structured output that Step 5 of the skill asks Claude to write about a non-disclosure agreement (NDA). These steps work through its header.

1. **Start with the Classification field.** It reads GREEN, YELLOW or RED, and Step 6 of the skill ties each to a route. GREEN is approved and sent for signature under delegation of authority, typically the same day. YELLOW goes to a designated reviewer with specific issues flagged, which typically takes 1-2 business days. RED means engaging counsel for a full review and preparing a counterproposal or standard form, typically over 3-5 business days.

2. **On a RED result, check whether the document is an NDA at all.** A document labeled as an NDA that contains substantive commercial terms is to be flagged RED immediately, and Claude is told to recommend full contract review instead.

3. **Confirm Parties and Type.** The type is Mutual, Unilateral (disclosing) or Unilateral (receiving).

4. **Look at Term.** If the confidentiality obligation is perpetual, the skill's standard position is 2-5 years, counted from disclosure or termination, whichever comes later. Its redline swaps the perpetual obligation for a defined term and offers a carveout that protects qualifying trade secrets for longer, on the view that they may warrant protection for as long as they remain trade secrets.

5. **Finish with Governing Law and Review Basis.** The first names the jurisdiction. The second shows Playbook or Default Standards, which tells you whether your organization's own screening criteria or the skill's defaults were applied.

The skill states that its analysis should be reviewed by qualified legal professionals before anyone relies on it.